On Google Cloud (Anthropic managed), List Files from the beta Files API is reached through the host `claude.googleapis.com`. The path contains the Google Cloud project, the location `global` and the workspace ID, and it ends in `/invoke/v1/files`. The request sends `anthropic-version: 2026-10-21` and a bearer token printed by `gcloud auth application-default print-access-token`.

```bash
curl https://claude.googleapis.com/v1/projects/$ANTHROPIC_GOOGLE_CLOUD_PROJECT/locations/global/workspaces/$ANTHROPIC_GOOGLE_CLOUD_WORKSPACE_ID/invoke/v1/files \
    -H 'anthropic-version: 2026-10-21' \
    -H "Authorization: Bearer $(gcloud auth application-default print-access-token)"
```